**Can one project have two preview servers?**

My repo has a frontend and a small API, and I assumed `.claude/launch.json` in the Claude Desktop Code tab only describes a single server.

**Answer:** It can describe several. `configurations` is an array, and each entry defines one server, so you can run different servers from the same project. Give every entry its own `name`, which is the unique identifier for that server:

```json
{
  "version": "0.0.1",
  "configurations": [
    {
      "name": "frontend",
      "runtimeExecutable": "npm",
      "runtimeArgs": ["run", "dev"],
      "port": 3000
    },
    {
      "name": "api",
      "program": "server.js",
      "port": 4000
    }
  ]
}
```

Here the frontend starts with `npm run dev`, while `program` runs `server.js` with `node`.